**`onRealTimeMediaStreamsStatus` and `onRealTimeMediaStreamsFail`**

`onRealTimeMediaStreamsStatus` and `onRealTimeMediaStreamsFail` are the two RTMS (Real-Time Media Streams) callbacks on `IZoomVideoSDKDelegate` in the Zoom Video SDK for Windows. The status callback is called when RTMS status changes and receives a `RealTimeMediaStreamsStatus`. The failure callback is called when RTMS fails and receives a `RealTimeMediaStreamsFailReason` in a parameter named `failReason`.

```cpp
void onRealTimeMediaStreamsStatus(RealTimeMediaStreamsStatus status) override {
    // Called when RTMS status changes
}

void onRealTimeMediaStreamsFail(RealTimeMediaStreamsFailReason failReason) override {
    // Called when RTMS fails
}
```